**Q: Our prompt template includes a random trace ID and the current time. They're tiny strings, so surely they're harmless to Claude's prompt cache?**

Size is irrelevant. The Claude API builds its cache key from the exact bytes of the rendered prompt up to each `cache_control` breakpoint, and one differing byte invalidates every breakpoint at or after that position. A value that changes on every request guarantees such a difference every time.

Timestamps, UUIDs and random IDs all fall in this per-request category, and there are two fixes. Eliminate the value from the prompt, or move it to the very end of the prompt. At the very end, the changing bytes come after your breakpoints and leave the cached prefix intact.